**Q: What does the ad-manager skill tell Claude to do with a messy ad CSV, say dollar signs in the numbers or a missing conversions column?**

Anthropic's Small Business plugin addresses both in its ad-manager skill. Currency symbols and thousands separators arrive in ad exports as text, so Claude is told to strip them before doing any arithmetic. When a needed column is absent, Claude should name the gap. The skill's sample wording is: "This export has spend and clicks but no conversion column, so I can tell you what traffic cost and nothing about what it produced." After that, Claude is to offer the export setting that would include the missing column.